"Why did we move the product launch, and who signed off on it?" A marketing coordinator back from leave has that question in her head, but it does not reduce neatly to keywords, and the answer is probably spread over a chat discussion, a few emails and a planning document.

The Enterprise Search plugin in the Claude marketplace accepts questions phrased this way. Claude takes the natural language question and decomposes it, meaning it breaks it into targeted searches across every connected source. It then synthesizes the results into a single coherent answer. The coordinator types her question as she would say it aloud after the `/search` command, and she reads one combined answer in place of separate result lists from each app.